**I read that `pdf_to_images.py` lets an Agent Skill inspect PDF forms visually. That script ships with the platform, right?**

It doesn't. In this example it's a script that you, the Skill author, have to write. The technique it supports is visual analysis: when inputs can be rendered as images, have Claude analyze them, since its vision capabilities help with layouts and structures. The Skill's instructions could read:

````markdown
## Form layout analysis

1. Convert PDF to images:
   ```bash
   python scripts/pdf_to_images.py form.pdf
   ```

2. Analyze each page image to identify form fields
3. Claude can see field locations and types visually
````

Step 1 works only once your own conversion script exists at `scripts/pdf_to_images.py`. The approach isn't limited to PDF forms and applies to other inputs that can be rendered as images.